**Five Zoom events, plus a default**

Five kinds of event reach their own branch in the Zoom plugin's sample Team Chat bot (anthropics/knowledge-work-plugins). A URL check arrives as `endpoint.url_validation`, a slash command or direct message as `bot_notification`, and a button click as `interactive_message_actions`. Installation and uninstallation arrive as `bot_installed` and `app_deauthorized`, and both simply log the account ID.

```javascript
case 'app_deauthorized':
  console.log('Bot uninstalled for account:', payload.accountId);
  return res.status(200).json({ success: true });
```

An event outside those five isn't rejected: it gets logged as unsupported and receives status 200 with `{ success: true }`. All of this routing sits in `handleWebhook` in `routes/webhook.js`.